**Three permission options with no inner fields**

Three options, none with any field listed inside it, make up the permission setting for the `edit`, `glob`, `grep` and `read` tools of a Managed Agents agent defined in Terraform. The setting decides between auto-approval and required confirmation of tool calls. In the Anthropic provider's `anthropic_beta_agent` resource it is `permission_policy`, set per tool in `agent_toolset_20260401`, and its optional nested attributes are called `always_allow`, `always_ask` and `auto`.

```terraform
tools = [{
  agent_toolset_20260401 = {
    configs = [
      { read = { permission_policy = { auto = {} } } },
      { glob = { permission_policy = { always_allow = {} } } }
    ]
  }
}]
```